If an MCP tool echoes a vault credential's secret in its result, a self-hosted Claude Managed Agents server leaves the secret there, even when the echo is a simple, unaltered copy. The server's replacement of echoed values covers a different credential, the agent identity token, a short-lived JWT naming the agent. Only a simple echo of that token is swapped for the text `[agent token removed]`.